A build engineer, Hannah, wants to learn which commands slow down her Claude Code sessions. Her home-made approach notes the clock before and after each call, but the numbers balloon whenever she steps away while an approval prompt waits.

Claude Code already supplies a cleaner figure. The JSON input to a `PostToolUse` hook, the handler that runs after a tool completes, can include `duration_ms`, the tool's execution time in milliseconds. Time spent in permission prompts is excluded, and so is time spent in `PreToolUse` hooks, which run before the call. The input example for a `Write` call shows `"duration_ms": 12`.

Hannah can log the value next to `tool_name` to compare tools. Because the field is optional, her script must cope when it is missing.